An engineer cataloguing the API features behind a furniture store's software reaches the shopping chatbot, which was recently changed to send only new messages per turn. The catalogue has a column for zero data retention (ZDR) eligibility. She needs the chatbot's entry and wants to know whether the entries for other features change.

The chatbot uses Message Threads, a beta of the Claude Messages API in which the `thread` field, sent with the `message-threads-2026-08-12` header, keeps a conversation on the server for a short time. Message threads are not ZDR eligible, so that is the entry. The API holds each thread in memory and deletes it no more than 1 hour after its last use.

The other rows stay as they are, because using message threads does not affect use of other ZDR eligible features.